A robotics startup's Kubernetes cluster has a small pool of nodes set aside for networking components, tainted so that ordinary workloads stay off. The developer installing the Claude Enterprise MCP tunnel stack, which lets Claude reach the fleet-telemetry MCP server, wants its pods on that pool and nowhere else.

Two values of the MCP tunnel Helm chart cover this case, and they do different jobs. Set `tolerations` so that the chart can run on tainted nodes. Set `nodeSelector` as well to keep the pods on those nodes. Since the startup wants both outcomes, its `values.yaml` needs both.

To see these alongside the chart's other values, run `helm show values` with the chart address. Check that neither key already appears in `values.yaml`, because Helm silently keeps only the last block of a repeated key. On a running install, apply the change afterward.